**Reorganizing a memory store from past sessions**

To get a reorganized version of a memory store built from past sessions, a developer on the Claude API starts a job that runs asynchronously and then polls it for the outcome. The beta Dreams API calls this job a dream. The Create a Dream operation launches one, and its response hands back the dream to poll:

```
POST /v1/dreams
```